**Stopping crash, error and performance reports from Claude Desktop**

Crash, error and performance reports go to Anthropic by default from a third-party (3P) deployment of Claude Desktop. An administrator can block them, in which case crashes are merely logged by the app. The same switch reaches further, ending product-usage analytics from the app along with the error reports from Claude Code. It appears as "Block essential telemetry" and is the boolean key `disableEssentialTelemetry`, introduced in version 1.2581.0 with `false` as its default.